# Four Qualities of Effective Claude Agents

An agent is a system in which Claude pursues a goal by calling tools repeatedly and deciding its next step from the results. The Claude Academy course "Claude with Amazon Bedrock" examines two such agents, Claude Code and Computer Use, and draws four shared qualities from them.

**1. Focused tool sets running in loops.** Agents do their best work with a handful of simple tools, each well defined and each with a clear purpose. Claude Code and Computer Use are both built this way, and both call their tools iteratively.

**2. Context from the environment.** Claude starts with no built-in knowledge of your particular codebase, application or system. The agent therefore needs tools that let it read the current state of whatever it is working on. How well it gathers that context has a direct effect on how well it performs.

**3. High-value tasks with low error costs.** The right job for an agent is complex and knowledge-intensive, yet forgiving of mistakes. Writing code is the model case: it demands significant expertise, but errors can be caught and fixed without catastrophic results. High-stakes decisions, where a mistake could do serious economic or safety harm, are not a place for agents.

**4. Continuous evaluation.** Rigorous testing is the only reliable route to an effective agent. A builder defines evaluation criteria and then keeps testing the agent against real scenarios. That testing covers the prompts and the tool descriptions, and its results show where the agent is weak and how to make it more reliable.